`status: "running"` is an answer that an application using async tools in the Claude Messages API can give to a tool call that is still in progress. Claude can end its turn before that call completes, so a response may come back with `stop_reason: "end_turn"` while the work continues. The application still owes the call's result and should send it once the result is ready. Basic `end_turn` handling that only prints the text doesn't wait for such a call.